**Q: We run three integrations: plain Messages API, Resumable Messages and Managed Agents. Can a single fallback credit wrapper cover all of them?**

One wrapper won't fit, because each case behaves differently. Fallback credit is the beta (`fallback-credit-2026-07-01`) that reduces caching costs when a refused Claude request is retried on another model.

- **Messages API:** this is the only place the feature is available. Send the refusal's token as `fallback_credit_token` on the retry.
- **Resumable Messages:** retry on another model with the resumption token, which gives the same credit. A request that turns on `resumption` can't send `fallback_credit_token`, and its refusals return `null` in that field.
- **Managed Agents:** fallback credit is not available, so the refused turn has to be handled through refusal and fallback handling rather than a credit token.